A graduate student uses Claude without a paid subscription, mostly on her phone. She has heard that work tools can now open inside the chat and assumes this is reserved for company accounts or for computers.

Neither limit applies. According to Anthropic's announcement dated January 26, 2026, interactive connectors (MCP Apps) are available in Claude on mobile, web and desktop. The plans covered are Free, Pro, Max, Ultra, Team and Enterprise, and the connectors are also available on Claude Cowork. Interactive connectors let her open and interact with tools such as Asana, Slack and Figma right in the conversation. On her Free plan, she starts by going to claude.ai/directory and connecting to apps under the "featured" section.